Keanon O'Keefe, MagicSchool's Senior Product Manager for AI Trust, Safety, and Quality, described the effect of the company's Claude-powered moderation layer in personal terms: "I can sleep better knowing we have a solution in place that effectively detects high-risk messages on our student platform." He said the 3x reduction in the false positive rate of self-harm and mental distress signals helps the K-12 company earn the trust of its customers and ensure that it is creating a responsible and safe AI experience for students.